**`File.binwrite` with a Files API download**

`File.binwrite` is the write step when a Ruby program saves a file that Claude generated. It receives a destination and the data read from the Claude Files API download, where `file_id` identifies the generated file:

```ruby
File.binwrite(path, client.files.download(file_id).read)
```

Set `path` to a location your program decides on; do not build it from the file's own name. The `client.files` interface belongs to Anthropic Ruby SDK 1.64.0 and later and is called with no beta header.